Daniel manages laptops for an engineering consultancy. He wants those machines to take Claude Code settings only from the firm's own Enterprise Admin Console organization when a developer signs in, and not from some other company's.

The managed setting `allowedAdminConsoleOrgUUIDs`, available in Claude Code v2.1.336 or later, does this. It lists the Enterprise Admin Console organizations whose settings a managed machine accepts, and Claude Code refuses a sign-in to any other Enterprise Admin Console organization. The value is either one UUID string or an array of UUID strings, and it is unset by default.

```json
{
  "allowedAdminConsoleOrgUUIDs": ["xxxxxxxx-xxxx-xxxx-xxxx-xxxxxxxxxxxx"]
}
```

Daniel sets it in the MDM policy if the machine has one, otherwise in a managed settings file. He should not expect it to restrict everything: the key doesn't limit claude.ai or Claude Console logins.